The estimated cost in a Claude Desktop usage report is a US dollar amount for each conversation and model, calculated by the app on the device. In a third-party (Desktop 3P) deployment, the app uses either Anthropic list prices or the rates set under **Models** on the **Connection** page, and labels which it used as `list` or `managed`. An example is `0.0133`, `list`. A model ID that the app can't match to a Claude model, such as a gateway alias, has no estimate unless a rate is set for that exact ID.